`customize`, `webEndpoint` and `assetPath` make up the customization options of `client.init()` in Zoom Meeting SDK Web Component View. According to the partner-built Zoom plugin's Component View skill, `customize` is an object of UI customization options, `webEndpoint` is a string that is set to `'www.zoomgov.com'` for ZFG, and `assetPath` is a string giving a custom path for AV libraries.

```javascript
await client.init({
  zoomAppRoot: element,
  webEndpoint: 'www.zoomgov.com',
});
```